Before a meeting with her business partner, Sofia, who runs a small web design agency, wants growth figures she can repeat aloud. Her CRM, the system that tracks customers and deals, shows large open deals, and she half suspects a rival has dropped its rates. The marketing-monday skill in Anthropic's Small Business plugin guards what ends up in her brief. It tells Claude not to invent attribution, meaning credit for which channel produced a sale, and not to invent a competitor move, because both get repeated to other people. It also tells Claude not to report CRM forecast value as revenue. The skill puts the principle this way: "Deal values are hopes; invoices are facts." Sofia's open deals are therefore not counted as money earned.